Code execution, web fetch, and advisor are server-side tools that Claude Models on Google Cloud (Google managed) doesn't support. The gaps in agent infrastructure are Agent Skills, the MCP connector, and programmatic tool calling, and Claude Managed Agents is absent too. Tool use in general is supported on this Google-operated offering, including the bash, browser use, computer use, memory, text editor, and web search tools.